**Claude models and their original training data**

Anthropic's AI models, including Claude, do not store text the way a database does. Once a model has been trained, it has no access to the original training data and does not pull from it. Training data here means the content, such as text, images and multimedia, from which a large language model learns patterns and connections between words and content.